**The next project won't fit**

Each new city that a food-delivery company launches in gets its own Google Cloud project, and the platform engineer connects every one to Anthropic. The latest attempt is stopped with a message about a cap.

That message in the Verification Portal, where cloud accounts are linked, is "Account limit reached". It means the organization already has the most accounts that it can link on the cloud that was selected, which here is Google Cloud. To link more, the engineer contacts the account team or Anthropic support, giving the organization's name, the account's ID, and the exact message.

The same message can also appear on clicking **Next** while granting access again to an account that is already linked, after a failed refresh. In that case, the engineer contacts Anthropic support and says that the account is already linked.